**Q: We sell Claude-based tools to a listed corporation's regional subsidiary and to two agencies of the same government. Can I check once per "family" for ZDR eligibility?**

Check once per legal entity. When you match customers against Anthropic's zero data retention (ZDR) eligibility list, subsidiaries and government agencies each get a separate check. That makes three checks here: one for the subsidiary and one for each agency. The parent corporation's match doesn't cover related entities unless Anthropic confirms it in writing. For each entity, compare its legal name and its primary domain with the list. Ignore personal email domains such as `gmail.com`.